**Q: I'm new to the email-agent demo and don't want to write a listener from a blank file. Are there examples I can copy from?**

Yes. In the email-agent demo of Anthropic's claude-agent-sdk-demos repository, a listener is a TypeScript file that reacts to email events, and the listener-creator skill points to four template files for common patterns:

- `templates/ai-classifier.ts` does AI-powered email classification and is the one marked as recommended.
- `templates/urgent-watcher.ts` does AI-based urgent email detection.
- `templates/auto-archive.ts` automatically archives newsletters.
- `templates/package-tracker.ts` handles package tracking with status extraction.

Start with `ai-classifier.ts` if none of the other three matches your case closely. The email-agent application is a demo intended for local development only and should not be deployed to production or used at scale.